`defaultModel` in Claude Desktop on third-party (3P), available in version 20.24353.0 or later, decides which model new sessions start on when `inferenceModels` is unset. It should name a model that every user may use. A gateway can include a model in its list and still refuse that model to a particular user. When this happens to the model named in `defaultModel`, the affected user's new sessions fail, and they keep failing until the user picks another model in the picker.